**What does a cache "keep-alive" request actually look like on Claude Mythos 5.2? Do I send a dummy message?**

No dummy content is involved. While your application is idle, send the previous request again, shortly before the 5-minute prompt cache entry would expire, with this value:

```json
"max_tokens": 0
```

Since the prefix is unchanged, the request reads the existing entry and refreshes its timer. You are billed for one cheap cache read and no output tokens.

The technique applies to Claude Fable 5.2, Claude Fable 5.1 and their Mythos counterparts. On these models `max_tokens: 0` is rejected in three situations: with `stream: true`, with structured outputs, and in Message Batches. Turn streaming off for the keep-alive, and use the 1-hour TTL in the other two cases.